`error_category` belongs to `subagent_retry`, the object that the TypeScript Agent SDK (v0.3.214 or later) puts on `tool_progress` messages while a subagent waits out an API error backoff. It is a token for selecting your own message text and is not meant for display. The values are `rate_limit`, `overloaded`, `authentication_failed`, `server_error`, `cloud_credential_error` and `unknown`. Later releases can add more, so handle any value you don't recognize the same way as `unknown`.

```typescript
function retryText(category: string): string {
  switch (category) {
    case "rate_limit":
      return "Rate limited, retrying";
    case "overloaded":
      return "Service is overloaded, retrying";
    default:
      return "Retrying after an error";
  }
}
```